**Why a Claude organization may be unable to link the Claude GitHub App**

An admin who can't get the Claude GitHub App linked to a Claude organization should check one setting first: whether zero data retention (ZDR) is turned on for Claude Code. Linking the app is not possible for any organization that has ZDR enabled for Claude Code, so the attempt fails as long as that configuration is in place.